Priya organized a two-day community conference and came home with hours of raw footage from the talks and the hallway. She wants a short recap for attendees and has never finished a video project. While browsing the Claude marketplace, she finds Cardboard, a plugin described there as an AI video editor for turning raw footage into finished videos. The kinds of output it names include social clips, highlight reels, product demos, vlogs and event recaps, so her recap is one of the stated uses. The marketplace page for Cardboard has an "Add to Claude" button, and its tagline reads: "Edit videos in minutes: upload clips, cut, add titles, preview and export in chat."